Hebbia, a finance AI company, described on claude.com in July 2026 how the time to build a deck for pitching a CEO has shrunk. Before AI, a junior banker needed 2-3 days to learn the company, pull financials and build slides. In the pre-Opus days, the timeline to a first draft compressed by 12 to 24 hours, and with earlier Opus models on Hebbia the job took about a day end to end. Hebbia then codified it into a Matrix of deterministic agentic steps that builds the final deck, financial model and internal research in a couple of minutes. Founding product manager Divya Mehta said Claude Fable 5 tightens it further.